To get a test working quickly, an engineer at a parking-reservation company wrote a loose rule that accepts tokens from nearly every service the company runs on Google Cloud. Login with Claude accounts now succeeds, and he is tempted to leave the rule alone.

It needs tightening. When a confidential client (an app with a back end) uses a signed JWT for signing in with Claude, a beta feature, `auth.claude.com` accepts any token from the identity provider that matches the app's settings. A token issued to an unrelated service would be accepted too if it matched.

On the app's **Client authentication** tab in the Claude Console, he can set a **Subject pattern**, which is compared with the token's `sub` claim, or claim conditions under **Advanced match options**. Either should be as narrow as the back end allows.